Fast mode, the option for significantly faster output token generation at premium pricing, changed in two ways on May 28, 2026. It launched for Claude Opus 4.8 as a research preview, on the Claude API only. It was also deprecated for Claude Opus 4.6, with removal set for approximately 30 days later. The migration targets named for Claude Opus 4.6 users were fast mode for Claude Opus 4.8 and fast mode for Claude Opus 4.7.